**Q: Quick check: the user management API prompt for Claude Code in Anthropic's guide "Scaling agentic coding across your organization" spells out every endpoint, admin ones included?**

Right. The guide's well-structured prompt example lists each expected endpoint with its HTTP method, path and purpose, in three groups. The `/api/auth` routes are all POST: register, login, logout, refresh, forgot-password and reset-password. The `/api/users` routes get, update or delete the current user's profile and change the password. The `/api/admin/users` routes are marked admin only:

```
GET    /api/admin/users           - List all users (admin only)
GET    /api/admin/users/:id       - Get specific user (admin only)
PUT    /api/admin/users/:id/status - Update user status (admin only)
DELETE /api/admin/users/:id       - Delete user (admin only)
```